A contracts manager supervises several negotiators and keeps repeating the same instructions: compare each clause with the team's standard positions, remove internal notes before sending, and check formatting before signature. He wants those standards applied every time.

Claude skills in Microsoft Word are built for this, as Anthropic's article "Claude for the legal industry" describes. Skills are reusable instructions that encode a team's playbooks and standards. In Word, they handle drafting, redlining and clause-by-clause comparisons against those playbooks, tracking every change and explaining the reasoning behind it.

The skills also take on the rote work between negotiation turns. They scrub internal comments before a draft goes to the counterparty, run a final formatting check on an execution copy, and pull fallback language from approved playbooks. Because the instructions are reusable, the manager's standards are encoded in the skill and need no restating for each draft.